**Leaked-token response: when it applies to an MCP tunnel**

The leaked-token response is Claude Enterprise's separate procedure for an exposed MCP tunnel token, and it is used only if none of the compromise cases fits. Two token situations fall outside it. One is possible exposure of a connect token together with a setup token. The other is a leaked token whose revocation has failed twice. Both call for the compromise response, which shuts the tunnel down and replaces it.